Guests at a hotel chain message a virtual concierge built on the Claude API. The team tuned it against tests in which it must hand angry or complicated requests to the front desk. After tuning, it forwards questions about breakfast hours too.

One-sided evals produce one-sided optimization. Every case rewarded escalation, so tuning against that set favored escalating more. An escalation eval needs cases in both directions: some where the handoff should happen and some where the concierge should answer by itself.

Refusals and tool use follow the same rule. A refusal eval pairs requests that should be declined with requests that should be fulfilled. A tool-use eval pairs situations calling for the booking tool with situations where calling it is wrong. The team should add the missing direction for each behavior it measures before tuning again.